An operations analyst at a hotel group needs a nightly job that pulls the company's own Zoom data into a report. Nobody is awake to click an approval screen, and the job concerns only the hotel group's account.

A Zoom Server-to-Server OAuth app fits this. As described by the App Types reference in the partner-built Zoom plugin for Claude, in Anthropic's knowledge-work-plugins repository, this Zoom Marketplace app type provides backend automation without user authorization. It requires no user interaction and accesses the data of the developer's own account. The reference names automation, reporting and integrations as what it is best for, and the analyst's job is both of the first two.

Should the group later want the system to react to Zoom events as well, the app type can stay the same, because a Server-to-Server OAuth app can include webhooks and WebSockets.